**Verification Portal: the Platform Zero Data Retention terms are missing**

The Verification Portal is where an admin accepts the Platform Zero Data Retention terms, but it may not show them. If that happens, ask your Anthropic account team before you continue. On Claude Models on Google Cloud (Google managed), you might first need to link a project for **Customer use**. Ask the account team which project to link, and consult the guidance titled "Keep ZDR off a Google Cloud project," where ZDR means zero data retention.